A well-formed hostname can still be refused when Claude Managed Agents validates a web tool configuration, because Anthropic's crawler may not be allowed to access that domain. Search localization can fail validation too. A time zone that is invalid as an IANA name is rejected, and so is a country the provider does not handle, in which case the message finishes with `not a country the search provider supports`. The fields to inspect are `allowed_domains` or `blocked_domains`, plus `country` and `timezone` inside the `user_location` setting of `web_search`.